Imagine that the Compose `setup` service of a Claude Platform MCP tunnel (research preview) exchanges its OIDC JWT without trouble, and the Tunnels API then replies `403`. The same can happen with the Helm Job form of the setup component. Since the exchange worked, the problem lies in what the federation rule permits. Either the rule's service account hasn't been added to the workspace that holds the tunnel, or the rule lacks the required scope. Add the service account to that workspace and set the scope to include `workspace:manage_tunnels`.